**`scripts/lint-tool-scope.py` and the JSON check**

`scripts/lint-tool-scope.py` is the cookbook tool-scope lint in the `claude-for-legal` repository. It makes sure that the orchestrators in the managed-agent cookbooks do not over-grant tools. Contributors run it before opening a PR, in addition to schema validation, and follow it with a Python one-liner that loads every file matching `**/*.json` through `json.load` as a sanity check:

```bash
python3 scripts/lint-tool-scope.py
python3 -c "import json,glob; [json.load(open(f)) for f in glob.glob('**/*.json', recursive=True)]"
```